A science lesson for third, fourth or fifth graders can open with 5–10 minutes on a launch phenomenon and give 15–20 minutes to an investigation. Students then spend 10–15 minutes in sensemaking discussion, 10 minutes writing a Claim-Evidence-Reasoning response and 5 minutes updating their model, and the last 3–5 minutes go to an exit ticket. This six-phase sequence is the grades 3–5 structure in `references/science.md` of the `k12-lesson-plan-creation` skill, published in the anthropics/k12-teacher-skills GitHub repository.